**Self-hosted sandbox + `environment_variable` vault credential: supported?**

No. In Claude Managed Agents (beta), vault credentials of type `environment_variable` are not supported with self-hosted sandboxes, the `self_hosted` environments in which your own worker runs the file and bash tools.

The reason is how this credential type delivers its secret. Code inside the sandbox sees only an opaque placeholder, and the real value is substituted at egress, as the outbound request leaves. That step requires Anthropic-managed egress, so the credential type is unavailable when you host the sandbox yourself. If your design depends on an `environment_variable` credential, such as an API key stored under a `secret_name` like `NOTION_API_KEY`, it can't be paired with a self-hosted sandbox.